**Write tools in the Salesflare connector for Claude: what are they called?**

There are eight, in two matching sets of four. The create tools, which add new records to the Salesflare CRM, are `create_account`, `create_contact`, `create_opportunity` and `create_task`. Each has an update counterpart for changing an existing record: `update_account`, `update_contact`, `update_opportunity` and `update_task`. Together they cover four record types, namely accounts, contacts, opportunities and tasks. The connector writes CRM data according to the permissions of the connected Salesflare user, so those permissions govern what these tools can change.